An archived agent in Claude Managed Agents is read-only. Archiving, done with `POST /v1/agents/{id}/archive`, affects existing and future sessions differently (a session is a stateful interaction that references an agent by ID). Sessions already using the agent continue to run. New sessions cannot reference it, and that restriction never lifts, because archiving is permanent and there is no unarchive operation to restore the agent.